Tunnel maximums in Claude Enterprise consist of one organization-wide count and five counts for each MCP tunnel. The organization can have 10 tunnels that aren't archived. A single tunnel allows 100 routes, 4 tunnel clients at a time, 2 unrevoked certificate authorities (CAs), 20 unrevoked connect tokens, and 20 unrevoked setup tokens. A tunnel client is a pod or host that runs the tunnel stack. Run no more than three of them in practice, because a change can add one.